Aisha routes parcel-delivery complaints with a script that needs a bare category name, and she has written a pile of regular expressions to clean up replies. The retrieval-augmented (RAG) classifiers in the Claude Cookbook guide "Classification with Claude" do it more simply with the Anthropic Python SDK. The prompt asks for the label between `<category>` tags, and a stop sequence ends the reply right after the label:

```python
MODEL = "claude-haiku-5-5"

response = client.messages.create(
    messages=[{"role": "user", "content": prompt}],
    stop_sequences=["</category>"],
    max_tokens=4096,
    model=MODEL,
)
text = "".join(b.text for b in response.content if b.type == "text")
label = text.split("<category>")[-1].strip()
```

`client` is an `anthropic.Anthropic` instance. The stop sequence trims the closing tag. A Claude Haiku 5.5 reply may begin with a thinking block, so the code joins only the text blocks and takes whatever follows `<category>`.